A developer at a surveying firm sends large scanned site maps to Claude and wants to know, before uploading, what size Claude will actually receive. Her guess of halving the width keeps missing.

The Claude Cookbook's Python zoom tool recipe (published November 22, 2025) includes `resized_size()` for this. An image costs one visual token per 28×28-pixel patch. High-resolution-tier models such as claude-fable-5 and claude-sonnet-5 allow 2576 pixels per side and 4784 tokens; for standard-tier models, use 1568 for both. An image that already fits is returned unchanged. Otherwise the function binary-searches along the long edge for the largest aspect-preserving size that fits.

```python
import math

MAX_EDGE = 2576
MAX_TOKENS = 4784

def count_image_tokens(width, height):
    return math.ceil(width / 28) * math.ceil(height / 28)

def resized_size(width, height, max_edge=MAX_EDGE, max_tokens=MAX_TOKENS):
    def fits(w, h):
        return (
            math.ceil(w / 28) * 28 <= max_edge
            and math.ceil(h / 28) * 28 <= max_edge
            and count_image_tokens(w, h) <= max_tokens
        )

    if fits(width, height):
        return (width, height)
    if height > width:
        resized_h, resized_w = resized_size(height, width, max_edge, max_tokens)
        return (resized_w, resized_h)

    aspect_ratio = width / height
    lo, hi = 1, width
    while lo + 1 < hi:
        mid = (lo + hi) // 2
        if fits(mid, max(round(mid / aspect_ratio), 1)):
            lo = mid
        else:
            hi = mid
    return (lo, max(round(lo / aspect_ratio), 1))
```